Marguerite runs a small market research shop, and an old conversation will not reopen in her browser even though she can see it listed in the Console. Her tool is the Chat SDK × Claude Managed Agents quickstart, where each conversation is a Managed Agents session.

When `/api/history` returns 404 for a session visible in the Console, the `ownedSession` check has rejected it. The session either belongs to a different agent than `CLAUDE_AGENT_ID` or is archived. The sidebar lists only this agent's sessions for the same reason.

She might instead see the message "This session has ended on the server". That means the session behind the conversation was archived, deleted or terminated, or that `.env` now points at a different agent. The remedy is to start a new chat, and the old transcript is still in the Console.